LaunchNotes standardized its own 16-person team on Claude, which Anthropic's case study describes as central to the company's daily operations. COO Jake Brereton said, "When we switched to Claude, we asked everyone to stop paying for other AI tools and standardize on the team plan." This internal use is in addition to the Claude features that LaunchNotes builds for its customers.